The Development Process for Anthropic's Computer Use Demo quickstart has three numbered steps. A contributor forks the `anthropics/claude-quickstarts` repository and creates a branch for the changes. The changes are then made following the project's coding standards. Finally, the contributor submits a pull request with a clear description of the changes. The steps appear in the file `computer-use-demo/CONTRIBUTING.md`.